**If we botch the install and the Helper script gets rejected, what does Claude Code do on that developer's machine?**

It stops using your organization's gateway or base URL. When the **Helper script** from the Enterprise Admin Console's **Connection** page fails the checks that Claude Code in the terminal makes before running it, Claude Code falls back to the provider and credentials that are set on the computer. If the computer has no provider set, Claude Code doesn't start.

Where you use a cloud provider without a base URL, the developer needs their own credentials in this situation. Running `/status` in Claude Code shows the developer why the script didn't run.